Priya returns to a mobile app project after a long break and finds a note that Claude kept about a launch deadline. She can't tell whether it was written before or after the schedule changed.

Claude Code can answer this through the note's own header. The note belongs to auto memory, the set of markdown files in which Claude stores what it learns across sessions. When Claude writes a memory file that begins with YAML frontmatter, Claude Code records the time of the write in a frontmatter field named `modified`, formatted as an ISO 8601 timestamp. Priya can open the file and compare that value with the date the schedule moved. Claude benefits too: when it reads the memory back, the timestamp shows it how current the fact is.